Seven operations for Prospect Management, five for Call List Management and two for Call History & Reporting add up to 14 endpoint operations under three tags. Several operations share a path and differ only by HTTP method, so the 14 fit onto 8 path templates. That is the coverage the Zoom plugin for Claude records, in its rest-api skill, for the Zoom Auto Dialer API.